**Q: Need exact model IDs for a config allowlist: which ones does Anthropic list as supported for retrying refused batch requests?**

Twelve IDs are listed for the pattern of finding refusals in a Claude Message Batch and resubmitting them to another model. Grouped by family:

- Claude Fable: `claude-fable-5`, `claude-fable-5-1`, `claude-fable-5-2`
- Claude Mythos: `claude-mythos-5`, `claude-mythos-5-1`, `claude-mythos-5-2`
- Claude Opus: `claude-opus-5`, `claude-opus-5-5`, `claude-opus-5-6`
- Claude Sonnet: `claude-sonnet-5-5`, `claude-sonnet-5-6`
- Claude Haiku: `claude-haiku-5-5`

The version numbers differ between families, so copy the IDs rather than generating them from a pattern. Fable and Mythos each appear in versions 5, 5-1 and 5-2, Opus has three entries, Sonnet has two, and Haiku has a single one.